Cutover, the switch of production traffic to a cost-optimized Claude API configuration, has checks on both sides. Beforehand, keep-or-revert decisions are made on eval evidence and the winner is shadow-run on live traffic, which roughly doubles production spend for the duration and needs its own approval. Afterward, the eval continues to run and the savings are confirmed in the usage and cost reports. That confirmation works only for attributable traffic, and a shared API key can rule it out.